Claude for Manufacturing's `time-config.md`, a reference file for the plugin's `onboarding` skill, calls a misaligned timestamp "a hole that looks like a value." By its account, nothing errors when clocks disagree. The data is there, it is well-formed, and it is wrong by an hour. Each correlation computed downstream inherits that error and still looks perfectly reasonable.